**Q: Can I control which plugins Claude Code suggests to my team in the terminal? And will that silence the tips too?**

You can control the suggestions, but the tips stay. The `pluginSuggestionMarketplaces` managed setting names the marketplaces whose plugins may appear as install suggestions in the terminal. A marketplace is a catalog of plugins that Claude Code fetches from a git repository, URL, or local path, so you choose at the catalog level. The setting doesn't affect Claude Code's built-in tips.

To limit where plugins may come from, rather than what gets suggested, use the `strictKnownMarketplaces` allowlist and the `blockedMarketplaces` blocklist, which are also managed settings.